**Q: If I'm planning a Zoom Phone integration from scratch, what order should the work go in?**

The `build-zoom-phone-integration` skill in the partner-built Zoom plugin (Anthropic's knowledge-work-plugins repository) lays out a common lifecycle pattern of seven steps:

1. Provision the account prerequisites: a Zoom Phone license, admin setup and SMS readiness.
2. Create an OAuth app and its scopes in Marketplace.
3. Choose the integration surface: Smart Embed (iframe plus postMessage), REST plus webhooks, or URI launch.
4. Capture real-time events through Smart Embed events and/or webhooks.
5. Persist call identifiers and correlate records.
6. Apply migration-safe data mapping and handle renamed fields.
7. Harden security.

Account setup and OAuth therefore come before the choice of surface, and security hardening is the final step in the list.